**A silent exit 1 caused by a trailing flag**

A shell script that exits with status 1 and prints nothing may have been given `--flag` as its last argument. In that position `shift 2` fails, and under `set -e` the failure ends the script with no output. Probing the argument parser exposes the problem, and the remedy is to check the remaining argument count for every flag with `[ $# -ge 2 ]`. Anthropic's claude-for-msft-365-install plugin lists this among the gotchas in its `verify` skill.